**How to tidy memory stores and dreams after an experiment**

These steps apply to Claude Models on Google Cloud (Anthropic managed), where Google Cloud IAM requires one permission per route. The surveying steps work with `roles/claude.viewer`. The steps that change something need `roles/claude.user` or `roles/claude.admin`.

1. **Find the stores.** Call `GET /v1/memory_stores`. That is the only thing `memoryStores.list` authorizes.
2. **Inspect the contents.** `GET /v1/memory_stores/{memory_store_id}/memories` and `GET /v1/memory_stores/{memory_store_id}/memory_versions` return lists, but their permission is `memoryStores.get`. Viewer, User and Admin all include it.
3. **Prune a store that you are keeping.** Everything at this level is `memoryStores.update`. It edits the store (`POST /v1/memory_stores/{memory_store_id}`), creates a memory (`POST .../memories`), changes one (`POST .../memories/{memory_id}`), deletes one (`DELETE .../memories/{memory_id}`) and redacts a version (`POST .../memory_versions/{memory_version_id}/redact`). Anyone who can edit a store can therefore delete its memories too.
4. **Retire a whole store.** There are two options. `POST /v1/memory_stores/{memory_store_id}/archive` uses `memoryStores.archive`, and `DELETE /v1/memory_stores/{memory_store_id}` uses `memoryStores.delete`.
5. **Handle dreams, if you have them.** Dreams is in research preview and available by access request. A dream started with `POST /v1/dreams` (`dreams.create`) is canceled with `POST /v1/dreams/{dream_id}/cancel` (`dreams.cancel`) and archived with `POST /v1/dreams/{dream_id}/archive` (`dreams.archive`). A Viewer can look at dreams through `dreams.get` and `dreams.list` and cannot do more.

Don't write a delete step for dreams, because no delete permission exists for them. Deployments follow the same pattern: `deployments.archive` is defined, and a delete counterpart is not.